# Moving a Rust service from the Claude API to Amazon Bedrock, step by step

This procedure assumes an async Rust program that already calls Claude through the official `anthropic` crate, which is in beta.

**1. Enable the platform's Cargo feature.** Every cloud platform that the Rust SDK supports has a feature of its own and a client of its own under `anthropic::platforms`. For Bedrock:

```bash
cargo add anthropic --features bedrock
```

**2. Pick the module by model.** The SDK has two Bedrock modules, `bedrock_mantle` and `bedrock`. A model offered only on `bedrock-runtime`, such as Claude Opus 5.6, requires `bedrock`. Each module's setup is shown in the crate's `src/platforms/<module>/mod.rs`, found under `~/.cargo/registry/src/` once the crate is installed.

**3. Build the client from the environment.** With `bedrock_mantle`:

```rust
let client = anthropic::platforms::bedrock_mantle::ClientBuilder::from_env()
    .region("us-east-1")
    .build()?;
```

`ClientBuilder::from_env()` finds the default AWS credentials, and so does the platform's `Client::from_env()`. Starting from `Client::builder()` skips that search entirely.

**4. Set the version header for older models.** When the model is Claude 4.6 or earlier, pinning an older Rust SDK release is not an option, because none exists. Add a header to the call instead, with a value that depends on the module:

| Situation | Addition to the call |
|---|---|
| Claude 4.6 or earlier on Bedrock | `.header("anthropic-version", "bedrock-2023-05-31")` |
| The same models through `bedrock_mantle` | `.header("anthropic-version", "2023-06-01")` |